A property manager has an agent that clicks through an old desktop program to enter maintenance orders, because the program offers no other way in. The agent runs on Claude Opus 4.8, and the developer wants it on Claude Opus 5.6.

Operating a desktop this way is computer use, and on Claude Opus 5.6 the migration target is the computer use toolset. From Claude Opus 5, 4.8, 4.7, 4.6, 4.5, 4.1, or Claude Sonnet 5, move computer use to the toolset and update your agent loop, the code that runs tool calls and returns their results. The maintenance agent needs both edits, and since they change `tools`, they should start in new conversations.

A narrower step applies from Claude Opus 5.5 or Claude Sonnet 5.5. On Amazon Bedrock, replace the `computer_20251124` tool with the toolset.